**Three fields that describe a key's organization**

Code that asks the Claude API about the organization behind an API key has three values to read in the reply. One gives the organization's name (`name`), another gives its ID (`id`), and the last states the object type (`type`). Together they make up the return value of `GET /v1/organizations/me`, an object that the Claude API calls `OrganizationInfo`.

```json
{"id": "12345678-1234-5678-1234-567812345678", "name": "Organization Name", "type": "organization"}
```